**Q: What do the cell colours mean in a model built with xlsx-author?**

There are three, and each marks where a cell's value comes from. Blue means a hardcoded input, black means a formula, and green means a link to another sheet or file. The xlsx-author skill, part of the earnings-reviewer plugin in Anthropic's financial-services repository, lists this rule under conventions that mirror the `audit-xls` skill. Its `openpyxl` example shows the first two colours in use:

```python
ws["C2"].font = Font(color="0000FF")           # blue = hardcoded input
calc["C5"] = "=Inputs!C2*(1+Inputs!C3)"        # black = formula
```

Here `ws` is the Inputs sheet, where `C2` holds a typed-in revenue figure, and `calc` is the DCF sheet, where `C5` holds a formula.